Checking that an Agent Skill's `description` is precise rather than merely wide takes negative test cases that come close to the skill's territory. The best ones overlap with the skill in vocabulary or concepts while really calling for another kind of work, so an over-broad description is likely to trigger on them by mistake. Such should-not-trigger eval queries are called near-misses, and they are worth more than any other negative case.